Draup for Sales includes hiring and workforce data among the account intelligence it gives business-to-business sellers. According to Draup's listing in the Claude marketplace, this data has three parts: an account's job postings, its headcount trends and the skills it is hiring for. An account in this sense is a company that the seller or account team is researching.